Mintlify, the developer documentation platform, saw gains in both engineering speed and retention with Claude, according to Anthropic's case study. Its team shipped features at 3-4x the previous rate, and the time from feature request to deployment dropped from 3-4 weeks to 1-2 weeks. Customer retention improved by 15%. Prospects specifically cited the AI assistant when choosing Mintlify.